`agent_identity.token_lifetime` (`CMA_AGENT_IDENTITY__TOKEN_LIFETIME`) sets how long an agent token from a self-hosted Claude Managed Agents server lasts, measured from its `iat` claim to its `exp` claim. The default is `5m` and the ceiling is `15m`. The floor is tied to another setting: it equals `limits.mcp_call_timeout` plus `1m`. Any token that the server has already sent remains valid until the time in its own `exp` claim.